The maintainer of a small Claude Code plugin lets users enter a value during setup, and his hook pastes that value straight into a shell command string. Users on version 2.1.207 report that the command is now refused.

Claude Code 2.1.207 began rejecting `${user_config.*}` placeholders in shell-form commands as a shell-injection fix. The rule covers plugin hooks, plugin monitors and the `headersHelper` of an MCP server. A shell-form command is one written as a string for the shell to run.

The fix depends on the component. A hook can switch to exec form, which passes arguments in an `args` array, or it can read the value from an environment variable:

```
$CLAUDE_PLUGIN_OPTION_<KEY>
```

Monitors and `headersHelper` commands should instead read the value inside the script itself, either from a config file or from the server's `env` block.